**When the exact order of steps matters**

Compliance-sensitive workflows, in which the precise sequence of actions counts, are the case Anthropic names for the tightest form of demonstration playback in Claude computer use. The instruction placed in the playback prompt is to carry out the recorded steps exactly as demonstrated. Should the interface have changed too much, the instruction is to halt and report it. Anthropic's May 13, 2026 article on computer and browser use best practices calls this setting Strict mode.